**I'm in two groups on our Claude Enterprise plan, and each group's custom role has a different default model. Which one do I actually get?**

You get the most capable of the two. When a member on an Enterprise plan belongs to several groups whose custom roles set different default models, Claude compares the model family first (Haiku, Sonnet, Opus), and the more capable family wins. Release date is the second test, so within one family the newer model takes precedence.

As an example, if one role defaults to Claude Sonnet 4.6 and the other to Claude Opus 4.7, your default is Claude Opus 4.7. Custom roles only count if your own role is set to "Custom." Members with the User, Admin, or Owner role use the organization default instead.